**Which settings does the Linked billing refresh sample hard-code?**

*Setting up config for our token refresher. What values does Anthropic's Python version start from, and is any of them tied to another?*

The Python sample that refreshes a Linked billing customer's OAuth tokens (Claude Platform OAuth, in beta) declares six constants:

```python
TOKEN_URL = "https://auth.claude.com/v1/oauth/token"
CLIENT_ID = "clid_01ABcDeFgHiJkLmNoPqRsTuV"
JWT_BEARER = "urn:ietf:params:oauth:client-assertion-type:jwt-bearer"
REFRESH_MARGIN_SECONDS = 600
REQUEST_TIMEOUT = httpx2.Timeout(10, connect=2)
SECOND_REQUEST_DEADLINE_SECONDS = 4  # keep this under the 10-second read timeout
```

`CLIENT_ID` holds your app's `clid_`-prefixed ID. The 600-second margin means a refresh happens once the access token has under 10 minutes left. The timeout allows 2 seconds to reach `auth.claude.com` and 10 seconds for an answer. Two values are linked: `SECOND_REQUEST_DEADLINE_SECONDS`, the window for one repeat send after a lost answer, must stay below the 10-second read timeout, so that a request that timed out is never sent again.